Every three months, account manager Giulia builds a review deck for her customer, digging through sales records and call notes to do it. Her teammates each structure theirs differently.

Anthropic used this case as its example of connectors and skills in the Claude for Google Workspace add-on, announced in public beta on October 6, 2026. Asked for a quarterly business review (QBR) deck, Claude can pull the account history from Salesforce and recent call notes through the Google Drive connector. If the QBR format is saved as a skill, the team can build the next deck following the same format and steps. This works because the add-on's sidebar has the same connectors and skills as Claude when the user is signed in with their Claude account.